A treasury analyst at a DAO sees that a real, held token has a balance but no cost figure, and he doesn't want to hunt for old prices by hand. The tres-cost-basis skill in the TRES Finance plugin for Claude Code sets out a chain of steps for this case.

When the assets without cost basis include any non-trivial ones (not spam or virtual), Claude is told to run the financial issues query filtered to HIGH severity and check for `missing_fiat` issues, which mark sub-transactions lacking a fiat price. It reports them alongside the asset results. If such issues turn up, Claude automatically looks up historical prices for each affected asset at the transaction timestamp, presents them to the analyst, and offers to apply them with a bulk fiat edit. The lookup happens without being asked, while writing the prices is left to the analyst's decision.